**Open-source financial services plugins repository**

The open-source financial services plugins repository is a GitHub repository run by Anthropic. It is where the company publishes the finance plugins for Claude that its guide to Claude for the financial industry covers. Plugins are one part of the Claude ecosystem for financial services, along with connectors, partner MCP apps and ten pre-built agent roles.